Client-side OpenTelemetry spans for both Messages API calls and Managed Agents requests are offered on three platforms. One is the Claude API, another is Claude Platform on AWS, and the third is Claude Models on Google Cloud (Anthropic managed). Any Claude model qualifies on these platforms, for either API. The capability is the Anthropic SDK's SDK tracing, which creates a span for each request that the SDK sends from your application.